Human and mouse datasets name their mitochondrial genes differently: human names begin with `MT-`, and mouse names begin with `mt-` or `Mt-`. To compute the mitochondrial percentage for either species, all three prefixes are matched and the result is stored in `adata.var['mt']`. The scanpy call `sc.pp.calculate_qc_metrics(adata, qc_vars=['mt'], inplace=True)` is run next. This is the approach taken by the data preparation reference in the scvi-tools skill of Anthropic's Bio-Research plugin.